Staging shows who approved each security exception, while production shows blanks, although a karaoke app's developer deployed identical code. The environments use different keys.

In the Claude Compliance API's Security posture results, an `attestation` (sign-off) has `attested_at`, an RFC 3339 UTC string, and three nullable fields: `state`, `comment` and `attested_by`. The last holds `type` (always `user_actor`) and a `user_id` starting with `user_`. It is `null` in three cases:

- The Compliance Access Key holds neither `read:compliance_user_data` nor `read:org_audit`.
- The person's account has been deleted or is being deleted.
- The endpoint does not return who attested for the organization.

A production key with only `read:compliance_org_data` can call the endpoint but gets no attester, so its scopes are the first thing to check. `comment`, at most 2,000 characters, is `null` if none was saved or if the top-level `comments_status` is not `available`.